**Q: My routine at the end of a task is always commit, push, open a PR. Can the Commit Commands plugin really do all three at once?**

Yes. The Commit Commands plugin in the Claude marketplace has a command for that full sequence:

```
/commit-push-pr
```

In one step it commits your work, pushes it to a feature branch and creates a pull request. One condition applies to the last part: creating a pull request requires the GitHub CLI, the command-line tool called `gh`, to be authenticated. Make sure `gh` is authenticated before you rely on `/commit-push-pr` to open the pull request for you.